Three backup models are configured for a true-crime archive tagger that returns schema-shaped JSON, yet some refusals arrive without the later backups ever running.

The tagger uses a `fallbacks` list, part of server-side fallback (beta on the Claude API, header `server-side-fallback-2026-07-01`). Such a list ends early and returns the refusal in two situations.

First, some refusal categories are excluded from server-side fallback. When the requested model or any fallback model refuses with an excluded category, the API returns that refusal and tries no further models.

Second, the API can accept a schema that it can't enforce on a particular fallback model. No attempt then runs on that model or on any entry after it. A request that uses structured outputs with a schema might therefore get no fallback, so the tagger must keep a code path for refused records.